"I fixed the wording that explains the price-staging tool, but the running server has not picked it up. Where does that text come from?" The question is from Imani, a platform engineer who hosts the back-office connector for a garden-supply shop.

She is running `merchant-mcp-server`, the reference MCP server in anthropics/commerce-agents. It sits between the hosted merchant agent on Managed Agents and a `MerchantBackend`, and serves tools such as `stage_price_update` and `apply_change`. The server reads its tool descriptions from the registry, `merchant_agent.tools.registry`, and it does so at startup.

Two things follow for Imani. The registry is where a description is changed, and a process started before her edit read the earlier text. Starting the server again loads the current descriptions:

```bash
python merchant-agent/managed-agents/merchant-mcp-server/merchant_mcp_server.py
```

It serves `127.0.0.1:8201/mcp`, reached through an HTTPS tunnel or her gateway.